**The organization profile in Anthropic's grant-rfp-writer skill**

Anthropic's Small Business plugin, kept in the anthropics/knowledge-work-plugins GitHub repository, includes a skill called grant-rfp-writer. The skill depends on an organization profile, a record of facts about the applicant that is built once and then read by every later step. The skill's reference file, `org_profile.md`, says that without this profile every opportunity search is guesswork and every go/no-go decision (the choice of whether to pursue an opportunity) is slow.

The first group of fields covers identity and registration, and the skill gives a reason for each one.

| Field | Reason given by the skill |
|---|---|
| Legal name and entity type | Eligibility constantly turns on it |
| EIN | Nearly every application requires it |
| UEI (Unique Entity ID) | Federal awards make it mandatory |
| CAGE code | It is used in federal contracting |
| SAM.gov status and expiry | An expired registration is an instant disqualification |
| State charity registration | Most states require it to solicit funds |
| 501(c)(3) determination letter | It is attached to nearly every foundation application |

Classification comes next. The profile lists NAICS codes for contracting, the NTEE code for nonprofits, and the size standard against the relevant NAICS code. It also lists any set-aside certifications: 8(a), HUBZone, WOSB or EDWOSB, SDVOSB, minority-owned, and state and local equivalents.

A third group describes capacity. It holds annual budget or revenue, staff count, service area, bonding capacity, and insurance limits and carriers. Audit status and the most recent audit date belong here as well, along with the indirect cost rate and whether that rate is federally negotiated. Accounting system adequacy is recorded where a funder tests it.